**Turning on a shared Claude plugin**

A shared Claude plugin that arrives turned off, on a Team or Enterprise plan, is enabled by its recipient: open the plugin and turn it on. Some plugins include a component that runs on the recipient's computer, such as a local MCP (Model Context Protocol) server or a hook. For those plugins, Claude asks the recipient to confirm before the plugin is turned on.